**My user settings have `language` set to `en_GB` under `spellcheck`. When I launch Claude Code with a `--settings` file that only enables spellcheck, the British dictionary is ignored. Aren't the two merged?**

They aren't. When more than one place has a `spellcheck` setting, Claude Code uses only one of them and doesn't combine fields from two places. The order is managed settings first, then `--settings`, then user settings.

Because your `--settings` file sets `spellcheck`, it wins, and the `language` in `~/.claude/settings.json` has no effect. Put the field in the file you pass to `--settings`:

```json
{
  "spellcheck": {
    "enabled": true,
    "language": "en_GB"
  }
}
```

A `spellcheck` entry in managed settings would override both.